`kubectl create secret generic` stores a replacement connect token when a Helm install of a Claude Enterprise MCP tunnel is corrected for a wrong domain or ID. Record the old Secret's name from `tunnel.connectTokenSecret`, then run:

```bash
(
  printf 'Connect token: '; read -rs TOKEN; echo
  [ -n "$TOKEN" ] && printf %s "$TOKEN" |
    kubectl -n mcp-tunnel create secret generic "tunnel-connect-$(date +%Y%m%d%H%M)" \
      --from-file=connect-token=/dev/stdin
)
```

Set `tunnel.connectTokenSecret` to the timestamped name that `kubectl` prints. An install with another install name uses it in place of `mcp-tunnel`. Research preview tunnels need release 3.0.0 or later.